During a long Claude Code conversation, earlier material gets compacted or dropped because the model can hold only so much text at one time. Prompts, replies from Claude and files that Claude has read all count toward that limit. To see what occupies the space right now, run `/context`; to manage the space, use `/compact` or `/clear`. This limited capacity is known as the context window.